A real estate portal's developer wrote a function to squeeze stored listing vectors down to one bit per number. For the values -0.03955078, 0.006214142, -0.07446289, -0.039001465, 0.0046463013, 0.00030612946, -0.08496094 and 0.03994751 it returns 178, which doesn't match the format of the portal's embeddings provider, Voyage AI by MongoDB (Anthropic offers no embedding model).

Voyage AI's binary quantization, requested through `output_dtype` on supported models, turns each positive value into 1 and each zero or negative value into 0. These eight values yield 0, 1, 0, 0, 1, 1, 0, 1. They are packed as 01001101 with the leftmost bit most significant; the function had reversed that order.

Under `ubinary` the byte is the unsigned integer 77. Under `binary` it is the signed integer -51, because offset binary computes 77 - 128.